A note like "5 of 7 days" on the morning dashboard of Anthropic's Claude for Manufacturing plugin tells the reader how many days support one side of a weekly comparison. It accompanies the metric name, last week's and this week's values, and the change. Scrap dollars, downtime minutes, OEE (overall equipment effectiveness) by component and output against plan are each compared this way, using `data_complete` records from the seven production days ending on the report day and the preceding seven. With no complete record in the earlier window, the comparison is omitted with a stated reason. The morning-plant-pulse skill calls these week-over-week movers.